**Chameleon Control: a marketplace plugin for Chameleon Admin users**

Chameleon Control is a plugin listed in the Claude marketplace at claude.com/marketplace/plugins/chameleon-control. It is aimed at people who manage property in Chameleon Admin, and it lets them put questions to Claude about the buildings, apartments and controllers under their management. The listing sums this up in one line: "Chameleon Control for Claude: ask about the buildings, apartments and controllers you manage in Chameleon Admin."

Two conditions come with that description. First, the plugin is read-only, so it serves for asking about what is managed in Chameleon Admin and not for changing it. Second, it has a stated audience, namely Chameleon customers in the European Union.

The plugin is a bundle of three components:

1. A connector, which carries the same name as the plugin, Chameleon Control.
2. A skill named `control`.
3. A command, `/project-health`.

Because the plugin and its connector share a name, it helps to keep the two apart. "Chameleon Control" as a plugin means the whole package of three parts. "Chameleon Control" as a connector means only the first part, the one that connects to the host `ai.chameleon-smarthome.com`. That address is the one shown for the connector in the marketplace listing, under the heading "What's included", where the skill and the command also appear.